The path `/anthropic/v1/messages` served the Messages API in 27 AWS regions, with global as well as regional endpoints, as of April 16, 2026. On that date Claude Haiku 4.5 and Claude Opus 4.7 could be obtained self-serve through the Bedrock console, and every Amazon Bedrock customer was eligible. The offering behind this endpoint is Claude in Amazon Bedrock.